`content_sha256`, a read-only attribute of the Anthropic Terraform provider's `anthropic_beta_memory` resource, holds the SHA-256 digest of the memory's UTF-8 `content` bytes. It is written as 64 lowercase hexadecimal characters. The server applies no normalization, which lets a client compute an identical hash locally. That local hash serves for staleness checks and as the value of a `content_sha256` precondition on update.